**I've got the html-plan plugin installed. To kick it off, I just type a slash command and say what I want built, right?**

Yes. The html-plan community plugin is invoked with the `/html-plan` slash command, and the text after the command describes the task you want planned. Its README gives this example:

```
/html-plan add send later to the composer
```

Here `add send later to the composer` is the task, written in ordinary words. The result is a single HTML page that lays out the plan for that task. The plugin is listed in anthropics/claude-plugins-community, a deprecated repository whose README warns that plugins installed from its marketplace may stop loading and should be installed again from claude.ai/plugins.